`agents-md@builtin` was the ID of Claude Code's built-in plugin that reads `AGENTS.md` before v2.1.285, and those versions ignored a `pluginConfigs` entry under the newer ID, `cc-plugin-agents-md@builtin`. Claude Code v2.1.285 and later reads an entry under either one. When earlier versions also read your settings file, use the older ID there:

```json
{
  "pluginConfigs": {
    "agents-md@builtin": {
      "options": { "instructionFiles": "claude-md-and-agents-md" }
    }
  }
}
```